**Sudden 404 from the Compliance API's Security posture endpoint**

*Our integration worked yesterday. Today the Security posture endpoint returns 404 and we changed no code. What should I look at?*

Check whether someone turned off the Security posture page in claude.ai. Once the page is off, the Compliance API's Security posture endpoint returns 404 for the organization, and it keeps doing so until the page is turned on.

The page is headed **Security Center**, and it is switched off with **Turn off Security Center**, found in the actions menu at the end of the header row. While off, it shows **Security Center is off**. An **Owner**, a **Primary owner**, or a member whose custom role has **Owner access** can turn it off and on.